**How do I tell which GitHub account a link or unlink event was about?**

*I'm building a small report of Claude GitHub App connections from the Compliance API, and I'd like readable names next to each row, plus something dependable to match rows on.*

Match on `github_installation_id`. In the Claude Compliance API feed (`GET /v1/compliance/activities`), both `github_app_installation_linked` and `github_app_installation_unlinked` always include it, and it holds GitHub's numeric ID for the installation. For readable labels, use `github_account_login`, the login of the GitHub organization or user account where the app is installed, and `github_account_type`, which GitHub reports as "Organization" or "User". Those two fields are optional and nullable, so your report should cope with rows where either one is missing.